An end customer may assume that zero data retention (ZDR) begins the moment Anthropic approves their application, so the vendor serving them should explain that it begins only after their traffic is moved. The move means sending their requests through the vendor's ZDR workspace instead of the one with 30-day retention. Its trigger on the Claude API is the customer's user profile showing `active` as the data retention exemption status.